Building a verification workflow with conditional branching and webhooks is one task that a Claude marketplace plugin says users can carry out in natural language. Creating verification sessions and managing them is another. Both tasks appear in the marketplace description of an identity and fraud Model Context Protocol (MCP) server, the Didit MCP server.